**We've had a Zero Data Retention arrangement with Anthropic for a while. Isn't Enterprise Frontier Safeguards just a new name for the same thing?**

They are separate options, and the older arrangement is called Legacy ZDR. It differs from Enterprise Frontier Safeguards (EFS, in beta) in three ways.

First, Legacy ZDR gives limited model and capability access, while EFS covers Claude's most capable models. Second, Legacy ZDR has no automated safety monitoring, while EFS traffic is checked by automated monitoring that Anthropic runs. Third, Legacy ZDR does not retain Sealed Safety Data (prompts, responses, and model reasoning, encrypted in Anthropic's format), while EFS writes that data to a bucket in your own cloud account.